A cloud architect at a hospital supplier has been told to call Claude through the company's Microsoft environment. She needs to learn whether Anthropic's Business Associate Agreement (BAA) applies there, and whether it matters who hosts the service. Her plan also includes a compliance feed.

The Claude API through Microsoft Foundry is eligible under Anthropic's BAA with the HIPAA configuration enabled. Eligibility holds for both the Anthropic-hosted and the Microsoft-hosted option. The feature set is narrower, though: some features are not available in Foundry, and the Compliance API is one of them. She should check the list of features unavailable in Claude in Microsoft Foundry and revise that part of the plan. Eligibility here concerns the Claude API. Claude Code through Microsoft Foundry is available but not covered under the BAA.